**Is there a built-in way to test the client's link to Anthropic on a Docker Compose Claude Enterprise MCP tunnel? And I can stop there if it passes, right?**

The tool is the `doctor` command, which you run on Docker Compose as the first step in tracing a failed request: checking the tunnel client's connection to Anthropic. You'll find it in the troubleshooting case for a tunnel client that never connects.

A pass isn't a stopping point. Follow the case for whichever result `doctor` gives, even a passing one. The remaining points of failure, in order, are the TLS handshake between Anthropic and the proxy and the proxy's routing to your MCP server. On a research preview tunnel, this requires release 3.0.0 or later.